To move from watching verdicts to acting on them, an Owner or Primary owner of a Claude Enterprise organization changes **Mode**, found under **Failure handling** in the Inference hooks settings, to **Block the request** or **Allow the request**. With enforcement on, denies from the AI security server then block requests again. Going the other way means choosing the non-blocking option and turning on **Enforce verdicts** so that prompts reach the server. That option is **Shadow mode**, and while it's active the page displays the badge **Shadow mode — not blocking**.